# Worked Example: Following Two Engagements Through the State Map

This trace runs the logic of the Zoom plugin's Contact Center web example (a partner-built Claude plugin in the anthropics/knowledge-work-plugins repository) against a made-up sequence of events. The IDs `A` and `B` are illustrative. The app holds its data in `stateByEngagement`, a `Map` keyed by engagement ID, and tracks the active engagement in `currentEngagementId`.

```javascript
function ensureState(id) {
  if (!stateByEngagement.has(id)) {
    stateByEngagement.set(id, { notes: "", formDraft: {} });
  }
  return stateByEngagement.get(id);
}

zoomSdk.addEventListener("onEngagementContextChange", (evt) => {
  currentEngagementId = evt?.engagementContext?.engagementId || "";
  if (currentEngagementId) ensureState(currentEngagementId);
  render(currentEngagementId);
});

zoomSdk.addEventListener("onEngagementStatusChange", (evt) => {
  const state = evt?.engagementStatus?.state;
  if (state === "end" && currentEngagementId) {
    stateByEngagement.delete(currentEngagementId);
  }
  render(currentEngagementId, state);
});
```

1. A context change arrives with ID `A`. The current ID becomes `A`, the map gains `{ notes: "", formDraft: {} }` under that key, and the app renders for `A`.
2. Another context change carries ID `B`. A second default entry is created, and the entry for `A` stays in the map.
3. The context returns to `A`. Because the map already has that key, `ensureState` creates nothing and any notes stored for `A` remain.
4. A status change reports a state other than `"end"`. Nothing is deleted, and the app re-renders with the new state.
5. A status change reports `"end"`. Since `A` is current, its entry is removed, `B` keeps its entry, and the app renders with `"end"`.
6. A context change comes with no engagement ID. The current ID becomes `""`, `ensureState` is skipped, and the render still happens.

If `"end"` arrived after step 6, no entry would be deleted, because deletion requires a current engagement ID.